Eleven months after signing up a regional theater, the makers of a playbill-drafting tool assume its Claude access will last forever, since tokens have been renewed every hour without fail.

Renewal doesn't work that way in Linked billing, the Claude Platform OAuth beta feature that gives each customer tokens billing only that customer. A refresh token's life is capped at 1 year, measured from the code exchange that took place when the theater was linked. Refreshing returns a new refresh token but does not push that deadline back.

Each refresh response reports both lifetimes in seconds: `expires_in` for the access token and `refresh_token_expires_in` for the refresh token. The team can turn the second number into a date, store it with the tokens, and plan to link the theater again before that date arrives.